"Deployed to staging." is the kind of output that an agent needs back after it calls a custom `deploy` tool. The Python client takes the `id` from the `agent.custom_tool_use` event that carried the call (named `event` below), puts the output in a text block, and marks whether the run failed:

```python
client.beta.sessions.events.send(
    session_id,
    events=[{
        "type": "user.custom_tool_result",
        "custom_tool_use_id": event.id,
        "content": [{"type": "text", "text": "Deployed to staging."}],
        "is_error": False,
    }],
)
```

Claude Managed Agents (beta) names this reply event `user.custom_tool_result`.